A recipe app's platform team is about to give a contractor read access to the Secrets in the namespace that connects claude.ai to its ingredients server. One engineer argues that this is harmless because nobody ever uploaded a signing key there.

With a Claude Enterprise MCP tunnel on Kubernetes, that reasoning fails under the setup token option. The install runs the setup component first, and that component stores its certificate authority (CA) and the server certificate in the Secret named `mcp-tunnel`. Whoever can read the namespace's Secrets can read the CA key, the contractor included.

Moving to "Your own CA" leaves the exposure in place, because `ca.key` then sits in the `tunnel-ca` Secret, readable by the same people. "Your own server certificate" is the option to use when the CA key must stay out of the deployment.